**`platform_federated_authentication`**

`platform_federated_authentication` is an activity type in Anthropic's Compliance API feed (`GET /v1/compliance/activities`) that covers two kinds of attempt. In the first, a federated workload identity attempted to exchange an OIDC token for Anthropic API credentials. In the second, an OAuth app attempted to authenticate with a token from its identity provider. The name can be supplied to the `activity_types[]` filter to list these attempts.